`task-budgets-2026-03-13` is the beta name for task budgets on the Claude API. In the Anthropic Ruby SDK it is listed in `betas:` on `client.beta.messages.create`, while the budget itself is described under `output_config`. The `task_budget` hash has a `type`, here the Symbol `:tokens`, and a `total`, here `64_000`, in this request to Claude Opus 5.6.

```ruby
response = client.beta.messages.create(
  model: :"claude-opus-5-6",
  max_tokens: 16000,
  output_config: { task_budget: { type: :tokens, total: 64_000 } },
  tools: [...],
  messages: [...],
  betas: ["task-budgets-2026-03-13"]
)
```